A platform group that already impersonates a service account for other Google Cloud APIs can use the same kind of configuration for Claude Models on Google Cloud (Anthropic managed). The same holds for Workload Identity Federation: the setup matches that of any Google Cloud API. What makes this possible is the SDK client's use of Application Default Credentials, or ADC. Every source of credentials that ADC supports can supply the Google access token the client sends.